A plant owner, Marguerite, asks whether requests that customers ignore for a month could drop off as "not bidding" automatically, to tidy up the list.

The claude-for-manufacturing plugin from Anthropic does not allow this. Its intake form contract, which defines the record of each request for quotation passed from the `customer-inquiry-intake` skill to `quote-build`, states: "Nothing in this contract lets a timeout become a decline."

Two rules enforce that. First, `inquiry_state`, the field for where the inquiry is in its own life, has only `open`, `stale` and `superseded`. It has no `closed` or `declined` value to fall into. Second, `customer-inquiry-intake` never writes `bid_decision_state: declined`. Only an estimator does. To clear those ignored requests as no-bids, Marguerite needs an estimator to decline each one.